**Channel notes in a private channel**

Channel notes are where Claude Tag saves what it learns in a private channel. They belong to that channel only. Claude never writes private-channel learning to workspace notes, which are the notes it saves in public channels. Because of this separation, confidential context shared in a private channel cannot surface in someone else's channel. What Claude picks up during people, finance or legal work stays with the members of the channel where it was discussed.